The office manager of a small plumbing company, Aisha, is lining up training for her dispatch team. They already use a chatbot from another vendor, and she hesitates because she assumes an Anthropic course will work only with Claude.

Her team's existing tool is fine. The Claude Academy course "AI Fluency for small businesses" recommends that learners have access to an AI chat tool so they can practice hands-on. The examples in the course use Claude.ai, but any chatbot will work. Aisha should make sure each dispatcher can open some AI chat tool while taking the course. They will see the examples demonstrated with Claude.ai and can do their own practice either there or in the chatbot the company already has.